**Q: What is DXC Assure, and where does Claude fit in it?**

Assure is the orchestration platform from DXC Technology that ties together the company's portfolio of insurance solutions. Claude runs inside every layer of it, from reading claims documents to logging each action an agent takes so that regulators can review it. When Anthropic published its case study on DXC, the company had been building on the Claude Platform for about a year to create Assure. The platform is API-driven and tied to DXC's existing solution portfolio, which means DXC's clients connect to it without custom setups.